Every morning Yusuf wants a digest of new restaurant openings posted to his food-delivery team's Slack channel. He says so during setup and expects a simple yes or no.

When a founder names a delivery destination, Anthropic's launch-your-agent skill tells Claude to name the connector route back. That means which MCP server, what credential it needs in a vault, and whether it can be wired today or becomes Next direction #1, the first planned upgrade.

Slack and email both take real setup: creating an app, OAuth or a webhook, and a token stored in a vault. For that reason the skill defaults to mocking the connector in v0, the first version of the Claude Managed Agents build, and wiring it for real in v1. The default is not a refusal. If Yusuf wants the real connection now, the skill goes ahead, after pulling the latest connector docs first.